**Configuring security on blockchain endpoints from Claude**

Security controls on blockchain endpoints can be configured in Claude through four named tools. For security rules, `create-security-rule` and `delete-security-rule` cover adding and removing them. For an endpoint's security more broadly, the tools are `list-endpoint-security` and `update-endpoint-security-options`. This group of four comes from QuickNode, the Claude marketplace plugin that brings enterprise blockchain infrastructure management into Claude through a single connector.